The build-mcpb skill in Anthropic's mcp-server-dev plugin gives a clear test for choosing MCPB, the packaged local MCP server format: use it when the server must run on the user's machine. Its examples are reading local files, driving a desktop app, talking to localhost services and calling OS-level APIs. When a server only hits cloud APIs, the skill says a remote HTTP server is almost certainly what the developer wants, and it refers to the build-mcp-server skill. Its wording is "Don't pay the MCPB packaging tax for something that could be a URL."